**Q: Surely Claude can't notice layout problems, like a dropdown showing up in the wrong spot? I figured it could only check whether something functionally happened.**

With computer use, Claude can detect visual layout bugs, because it takes screenshots of the desktop it controls and checks visual behavior in them. Claude Academy's QA example demonstrates this on a React @-mention autocomplete component. Claude ran three tests. The first two passed: typing "Did you read @" displayed options, and pressing Enter added a mention. The third failed. After backspace was pressed, the autocomplete dropdown appeared in the wrong location, and Claude's report marked "Backspace Autocomplete Positioning" as failing, with the "document.pdf" list shown at the top of the page. Findings like this should still be reviewed, and important ones verified manually.